The assertion `cache_read_input_tokens > 0`, applied to the second of two identical Claude API requests, turns prompt cache verification into an integration test. A positive value means the repeat request was served tokens from the cache. In Python, with `response` holding the second response:

```python
assert response.usage.cache_read_input_tokens > 0
```

Monitoring on the `usage` fields is an alternative with the same goal. Either is preferable to checking once at setup.